**The `content_scan` field of a PluginVersion**

`content_scan` holds the content scan of a Plugin version in the PluginVersion object, which the Claude API's Create Plugin Version endpoint returns after an upload. The field is null when the version has not been scanned. A sample response shows three keys, `assessment`, `reason` and `status`:

```json
"content_scan": {
  "assessment": "warn",
  "reason": "credential_exposure",
  "status": "completed"
}
```

Only Claude Enterprise organizations can use the Plugins API; it is not offered to Claude Platform (Claude Console) organizations or to organizations with HIPAA readiness enabled.